A new sales development rep opens an account record and finds a jumble of activity: logins, forum posts, a funding headline, a meeting note. She wants some way to sort it before deciding what any of it means.

The account-research skill in the Common Room plugin for Claude includes a reference file for this, `signals-guide.md`, titled "Common Room Signal Types — Interpretation Guide." It sorts account signals into four categories. Product signals (1st-party) cover things like active seats, logins and trials. Community signals (2nd-party) cover posts, forum threads, documentation views and events. Intent signals (3rd-party) cover hiring, funding, news and tech stack changes. Relationship signals cover meetings, open CRM opportunities and champion job changes. Under this scheme her logins count as product signals, the forum posts as community, the funding headline as intent and the meeting note as relationship.